Parallel Tool Use covers what happens when the Claude API returns several tool calls in one response. It has its own execution semantics, which an application needs to understand. Continued parallel calling depends on result-formatting rules: following them is what keeps parallel calls working. The behavior is not mandatory, since parallel calls can be disabled by a developer who does not want them.